# Five Misconceptions About Claude Fable 5.1, Corrected

**"Thinking is configured with `budget_tokens`."** That manual mode, called extended thinking, belongs to earlier models. Claude Fable 5.1 has a single mode, adaptive thinking, which is always on and lets the model decide how much to think. Developers influence the depth through `effort`, whose Claude API default is `high`.

**"Lowering effort mid-conversation throws away the prompt cache."** Per-message effort lets a Claude Fable 5.1 conversation change its effort level partway through and leaves the prompt cache valid.

**"The 300k beta header works on any recent model."** The `output-300k-2026-03-24` header is a beta that applies to the Message Batches API, where it allows up to 300k output tokens. The models named for it are Claude Opus 5.5, Opus 5, Opus 4.8, Opus 4.7, Opus 4.6, Sonnet 5.5, Sonnet 5, Sonnet 4.6 and Haiku 5.5. Claude Fable 5.1 is absent from that list.

**"One model ID works everywhere."** The plain `claude-fable-5-1` serves the Claude API, Microsoft Foundry, Claude Platform on AWS, and both the Google managed and Anthropic managed forms of Claude Models on Google Cloud. Amazon Bedrock expects `anthropic.claude-fable-5-1`, and Amazon Bedrock (bedrock-runtime) expects `global.anthropic.claude-fable-5-1`.

**"Claude Mythos 5.1 is a premium tier anyone can buy."** Claude Mythos 5.1 has the same capabilities, specifications and prices as Claude Fable 5.1. What differs is who may use it: only organizations that have been verified through one of Anthropic's verification programs, such as the Cyber Verification Program. Access is requested by applying to the program matching the use case, or by contacting an Anthropic, AWS, or Google Cloud account team.